**Q: We're new to Claude Tag. Our call recorder drops transcripts into a channel on its own, often when nobody's around. Does a person have to @ Claude before anything happens?**

Not if proactive replies are on for that channel. The setting is called Respond automatically. While it is on, Claude Tag picks up every transcript post in which the recorder itself includes @Claude, so no teammate has to tag it.

The tag still has to be in the post, so make sure the recorder adds @Claude to each transcript. Combined with a standing responsibility (an instruction sent once in the channel), Claude then posts decisions and action items in each transcript's thread.